At a logistics startup, the engineers use different AI coding tools, and their lead, Tomás, keeps one shared instructions file for all of them. Two new hires prefer Claude Code. Tomás dreads maintaining a duplicate file that will drift out of date, and he doesn't want to add another step to onboarding.

According to Anthropic, he can avoid both. Claude Code reads AGENTS.md when a project contains no CLAUDE.md, so a team that keeps a single instructions file for several coding tools doesn't need a second copy. Anthropic also says there is nothing to set up when someone opens the project for the first time.

For Tomás, that means keeping the shared rules in AGENTS.md and not creating a CLAUDE.md. The new hires clone the repository and start Claude Code, provided they run version 2.1.277 or later (2.1.281 or later in some setups).